Model IDs and versioning, a Claude Platform page at https://platform.claude.com/docs/en/about-claude/models/model-ids-and-versions, explains the naming of Claude models. It describes how model IDs work, how aliases work, and how pinned snapshots work. Model IDs can vary with the platform. Claude Mythos 5 shows this: it is `claude-mythos-5` on the Claude API and Microsoft Foundry, and `anthropic.claude-mythos-5` on Amazon Bedrock.